A first-year doctoral student in genomics dreads spending months typing out analysis scripts before reaching any real scientific question. Professor Sarah Kummerfeld, Chief Scientific Officer of Australia's Garvan Institute of Medical Research, described that pattern in a Q&A with Anthropic: typically a PhD student does all the work and writes every line of code, and it takes a long time. With Claude, she said, "even our PhD students are essentially becoming managers." What they manage is a team of AI agents, rather than doing each step by hand. According to Kummerfeld, this lets the students be a lot more productive, think at a high level, get into the science, and come up with hypotheses in a way that wasn't possible before.